**Reading what a message batch produced, in Rust**

The individual responses of a message batch come from their own endpoint, `GET /v1/messages/batches/{message_batch_id}/results`, and they arrive in Rust as a `JsonlStream<MessageBatchIndividualResponse>`. Calling `retrieve` on a batch returns a `MessageBatch` instead, so it is a different call. To obtain the stream with the Anthropic Rust SDK, build a `BatchResultsParams` and await `client.messages().batches().results`.

```rust
// results_params: BatchResultsParams
client.messages().batches().results(results_params).await
```